Artifact watching in Claude Code changed in version 2.1.283. A watch that was armed automatically, as opposed to one you asked for, ends after 3.5 hours with no activity. Two actions re-arm it once it has ended: publishing the artifact again, or watching the artifact again.